An IT administrator, Graham, works where every login goes through single sign-on. Before relying on a scheduled error digest, he wants to know what the install step creates and whether his company will accept its access.

The Sentry triage quickstart in `anthropics/claude-quickstarts` is set up like this:

```bash
uv sync
./agents/setup.sh --org <organization-slug> --project <project-slug>
```

The script writes `sentry-config.json`. Then `ant apply` creates the Claude Managed Agent, its environment and the vault that holds the Sentry credential, and writes `claude-lock.json`. Finally `oauth_setup.py` opens the browser for a consent that Graham completes himself.

He should read the `credential: validation status` line. According to the quickstart's `skill.md`, `invalid` means the SSO/custom-scheme limitation: the organization rejects the user-bound OAuth token, and the vault cannot send the `Sentry-Bearer` scheme that an org-issued token needs.